**Q: Email agent demo, backend action handler. How do I read and save UI state?**

Use `context.uiState`. In the email agent demo from the anthropics/claude-agent-sdk-demos repository, UI state is the persistent structured data that custom React components display. Backend actions and listeners both reach it through the context object they are given:

```typescript
// Get UI state
const state = await context.uiState.get<MyState>(stateId);

// Set/update UI state
await context.uiState.set(stateId, newState);
```

`get` takes the state ID and a TypeScript type parameter (here `MyState`, an interface you define for your data). `set` takes the same ID plus the new state, and it serves for both setting and updating. Await both calls, and pass an identical `stateId` to each of them.